# The Salesforce Beta and Its Retirement in Claude Desktop

Organizations that manage Claude Desktop centrally, through the **Desktop 3P** pages of the Enterprise Admin Console or through managed configuration, can give Claude access to their Salesforce records. Two pieces make this work: the Salesforce plugin, which comes from a plugin marketplace, and Salesforce's hosted MCP server, which Claude Desktop reaches through a managed MCP server entry that an admin defines.

Some organizations set this up with Salesforce's beta, and the URL in the managed MCP server entry shows whether yours did. An address ending in `headless-360` belongs to the beta. The current production address is `https://api.salesforce.com/platform/mcp/v1/platform/headless`, and the current sandbox address is `https://api.salesforce.com/platform/mcp/v1/sandbox/platform/headless`.

Salesforce retires the `headless-360` server on March 8, 2027, so an organization on the beta should finish its move before that day.

The move has three parts, and each falls to a different role. First, a Salesforce admin repeats the whole org preparation, which yields a new Consumer Key, the value that Claude Desktop uses as its OAuth client ID. Second, the admin who manages Claude Desktop changes the marketplace entry and the MCP server entry to their current values. Third, each user installs the new Salesforce plugin and connects it.

The third part cannot be skipped by keeping the old plugin. As soon as the entries change, the beta's plugin stops working. A user installs the replacement from **Plugins** in Claude Desktop, then clicks **Add** next to **salesforce** under **From your organization** and signs in to Salesforce in the browser.